S3 Object Lock must stay off in an Amazon S3 bucket used as customer-owned storage for Enterprise Frontier Safeguards (EFS, beta). Turning it on makes the bucket fail **Test setup**, the check a bucket passes to become **Ready**, and also Anthropic's daily check. Adding a lifecycle rule that expires or archives objects has the same result. The one accepted way to change the bucket's lifecycle rules is to set `ReviewExpiryDays`.